**Must I create a fresh session for every follow-up goal?** A Claude Managed Agents session built a forecast as its outcome. Next I want a summary memo, graded separately.

Reuse the session. Managed Agents (beta) supports only one outcome, a goal graded against a rubric, at a time, but you can chain outcomes in sequence. Wait for the forecast's terminal `span.outcome_evaluation_end` event, then send a new `user.define_outcome` for the memo. An end event with `needs_revision` isn't the terminal one, because the agent starts another iteration on the forecast.

The session retains the history of the prior outcome after its final evaluation. If the follow-up needs no grading, you can skip the second outcome and continue the session as a conversational one.